# Design note: how hard the agent works and how it paces itself

The agentic search harness in the Claude Cookbook runs `claude-sonnet-5-5` on the Claude Messages API from Python. Three request settings govern the effort that goes into each question:

```python
THINKING = {"type": "adaptive"}

OUTPUT_CONFIG = {
    "effort": "max",
    "task_budget": {"type": "tokens", "total": 3_000_000},
}
```

These dicts are passed as `thinking` and `output_config`. Task budgets are in beta, so `betas` includes `task-budgets-2026-03-13`.

**Adaptive thinking.** A research run contains many tool calls, and only some return something unexpected. With `thinking` of type `adaptive`, the model can reason between calls when a result surprises it and leave thinking out when a result is unremarkable.

**Effort.** The goal is to match published scores, and a model card reports its numbers at that model's top effort tier. The harness follows the system-card configuration for this reason. Anyone targeting a different Claude model replaces the effort tier with the one in that model's card, and also takes the card's compaction trigger, the input-token count at which the server summarizes the history.

**Task budget.** `task_budget.total` informs the model of its cumulative output allowance over every turn and every compaction of the task. Knowing the total lets it pace the research and avoid quitting early.

**Why 3 million.** The figure comes from the BrowseComp configuration, which pairs a 3M budget with compaction. It was selected so that compaction is meaningful in the harness. DeepSearchQA questions run under the same settings mostly complete well short of 1M tokens, and those questions never set off compaction.